**`retired_keys` and `retired_buckets`**

`retired_keys` (under `cmek`) and `retired_buckets` (under `storage`) are arrays in the Claude API's beta Google-managed project data controls for Claude on Google Cloud's Agent Platform. They list the keys and buckets that a region has retired, earliest `expires_at` first, and appear whether the control is `enabled` or `disabled`. A retired key entry holds `external_key_id` (`ekey_...`), `region` and `expires_at`, the RFC 3339 time when the entry is removed. A retired bucket entry holds `bucket_name`, `project_number`, `region` and `expires_at`.